**My `.env` has no workspace retention line. Is idle cleanup already off?**

*I'm rolling back self-hosted Claude Managed Agents on Docker Compose. I never configured cleanup of idle sessions' files, so I figure there's nothing to disable.*

A missing line doesn't mean off, because the default limit is 7 days. Idle cleanup deletes the `/workspace` files of idle sessions, and on Docker Compose `CMA_SANDBOX_WORKSPACE_KEEP` controls it. If the new `.env` has a value for it, record that value first. Then put this in both `.env` files, the old Compose directory's and the new one's, adding the line wherever it's absent:

```bash
CMA_SANDBOX_WORKSPACE_KEEP=0
```

If your old release has no idle cleanup, the line is still safe to include there.